Moving from a Max or Ultra plan to a Team plan breaks the connection that delivered monthly API credits. Those credits for the Claude Platform reach a subscriber through a linked Claude Console organization, and the Max or Ultra link ends with the move. The team's credits need a new claim. Only a Team Owner or Primary Owner can make it, and only after the Team plan has been active for seven days.